# Review of a rollout plan: explicit model list for Claude Desktop on 3P

**The plan.** An administrator connects Claude Desktop on third-party (3P) to a LiteLLM gateway. The plan sets `inferenceModels`, the app's explicit model list, to a single entry, `bedrock/us.anthropic.claude-opus-5`, and leaves `modelDiscoveryEnabled` alone. It also asks the gateway team to add `supports_1m: true` and `anthropic_family_tier` to the gateway's `GET /v1/models` response.

**Comment 1: the ID is right.** An explicit list takes the place of discovery, and its entries must match what the gateway expects. The routing prefix belongs in the ID for a LiteLLM-style gateway.

**Comment 2: the app will not call `/v1/models`.** Every entry here is a full model ID, so the app skips that request unless `modelDiscoveryEnabled` is `true`. This is the same arrangement that suits a gateway with no `GET /v1/models` endpoint at all: list full IDs that the gateway accepts, and no call is needed.

**Comment 3: the gateway change would have no effect.** With the call skipped, the app ignores `anthropic_family_tier`, `is_family_default`, `display_name`, `description`, `supports_1m` and `max_input_tokens` in the response.

**Requested change.** Move the two settings onto the `inferenceModels` entry, and note the different spelling:

| Purpose | Gateway response | `inferenceModels` entry |
|---|---|---|
| Tier served | `anthropic_family_tier` | `anthropicFamilyTier` |
| 1M-token context window | `supports_1m` | `supports1m` |

For discovered models only, a `max_input_tokens` value of at least 1,000,000 in the response is an alternative to `supports_1m: true` for marking 1M-token support.